How will a freight-customs paperwork agent's team know that its repairs worked? The agent, on Claude Fable 5.1, rewrites earlier turns, and the dashboard counts failed requests. That count overstates the damage, because one stale `thinking` block fails again on every later request that replays it.

A preserved-thinking migration measures conversations instead. A prefix break is an edit that makes the history before a thinking block stop matching what produced it. The baseline is two numbers, taken with the replay probe on the same test slice and recorded before any fix:

1. the share of conversations with at least one prefix break
2. the turn at which each of those conversations first breaks

If an eval score exists for the current harness, the team writes it down too. It counts as a clean baseline only if those eval runs got no 400s from the preserved-thinking check.